A game studio's build assistant has several hundred functions for assets, levels and releases. The developer wants Claude to look them up on demand, and is curious about the mechanics: if the lookup happens on Anthropic's side, does a copy of the function catalog stay there between calls?

For the tool search tool on Claude Platform, it does not. Tool search is a server-side tool run by Anthropic. The tool definitions in the request are searched in memory per call, and nothing is stored after the response. The feature is eligible for zero data retention (ZDR), with restrictions applying to Covered Models.

In practice, the studio sends every full definition in the Claude API `tools` array on every request, including those marked `defer_loading: true`, along with `tool_search_tool_regex_20251119` or `tool_search_tool_bm25_20251119`. Both variants are available on Claude 4.5 and later models.